**Q: I assumed that when a run fails in the TypeScript Agent SDK, the result drops the cost and timing fields. Do I need separate logging code for failures?**

No, those fields are there either way. `SDKResultMessage`, the final message with `type: "result"`, has a success arm (`subtype: "success"`) and an error arm (subtypes such as `"error_max_turns"`). Both always carry `uuid`, `session_id`, `duration_ms`, `duration_api_ms`, `is_error`, `num_turns`, `stop_reason`, `total_cost_usd`, `usage`, `modelUsage` and `permission_denials`. `stop_reason` is a string or `null`, and `modelUsage` is an object keyed by model name.

One logging path therefore handles both outcomes without narrowing on `subtype`:

```typescript
if (message.type === "result") {
  console.log(message.session_id, message.duration_ms, message.num_turns);
  console.log(message.total_cost_usd, message.permission_denials.length);
}
```

Treat `total_cost_usd` as an estimate rather than a billing statement.